**Scopes for the `autoMode` block**

`autoMode`, the settings block that configures the classifier in Claude Code's auto mode, is read from three scopes:

| Scope | File | Use for |
| :- | :- | :- |
| One developer | `~/.claude/settings.json` | Personal trusted infrastructure |
| Organization-wide | Managed settings | Trusted infrastructure distributed to all developers |
| `--settings` flag or Agent SDK | Inline JSON | Per-invocation overrides for automation |

The classifier is the component that reviews tool calls in place of routine permission prompts.